**Q: New to this. Can Claude help me get through my Outlook inbox, especially those endless reply-all chains?**

Claude for Outlook is the tool for that, and it appears as a sidebar in your inbox. For a long email chain, ask it for a clear summary or for a set of next steps. It also helps you triage mail. When you need to respond, it drafts replies using context from related threads and from your calendar, so the draft can draw on more than the single message you are answering.